"We haven't even agreed on how to run the thing," says the tech lead at a vintage clothing resale site. Her team wants a buying assistant, and three engineers favor three different ways of running Claude.

Claude for commerce, an open-source blueprint for a shopping agent and a merchant agent, lets them compare real code. Each agent comes as a working implementation on the Messages API, on the Claude Agent SDK, and on Claude Managed Agents. The blueprint also has runnable examples for retail, travel, telecom, and entertainment, plus a Claude Code plugin that scaffolds the same design against the team's own systems.

The GitHub repository at github.com/anthropics/commerce-agents holds the code, the setup instructions, and the safety documentation. The team forks and adapts it, since the blueprint is a reference implementation and not a supported product or hosted service.